**We're moving our async-tool agent to Claude Fable 5. Will the recommended wait-call answer still make sure that we get Claude's reply?**

It never made sure of that on any model, and it helps less on Claude Fable 5 than on the other models. The Claude API offers two aids here: the recommended text for answering a call to the `wait` tool, and a tool that you give Claude for sending the user a message. Each makes it more likely that your application gets Claude's reply or report.

Neither is a guarantee. Claude can still write text and then call `wait`, and on some models text before a tool call can arrive as a `thinking` block that's empty at the default `thinking.display`.